Two jobs pass from the runner to the developer once C# code modifies state inside the loop of the Claude API's tool runner (beta). One is running the tool that Claude asked for, since the runner leaves that turn's calls unexecuted. For a weather tool and the block containing the request, `await getWeatherTool.ExecuteAsync(toolUseBlock, default)` does it. The other is recording the turn by pushing Claude's message together with the tool result; skipping this stops the conversation from advancing. The methods that trigger this handover are `SetParams()` and `PushMessages()`.